Three complaints reach a platform architect at a game studio in one week: the agent is slow to begin, security dislikes where the access keys sit, and a crash wiped out a long job. She suspects a shared cause.

Anthropic's Applied AI team traces several such production hurdles to one common architectural choice. The agent harness, the software that calls Claude, often runs inside the same container as the filesystem it works on. Each complaint follows from that layout. The container has to spin up, paying a startup cost, before Claude can think. The agent and its code execution live right next to the credentials. When the container dies, the run dies with it. Anthropic says Claude Managed Agents solves these problems by running the harness separately from the sandbox where code executes.